Picking a Fable model that can continue a paused turn on any of the three AWS options leads to two versions: Claude Fable 5.1 and Claude Fable 5. Amazon Bedrock, Amazon Bedrock (bedrock-runtime) and Claude Platform on AWS all include them in the Resumable Messages beta on the Messages API. Platform limits remain. AWS GovCloud is left out on both Bedrock offerings, and bedrock-runtime calls have to use InvokeModel because Converse isn't covered.